**Thirty-two replies in an hour**

Thirty-two replies leaving an owner's domain within one hour can destroy its sending reputation, and real customer mail suffers for months. A broken web form or a bot can trigger that kind of flood. The recommended handling is to report and ask: "32 inquiries overnight, 6x normal, 19 near-identical. Looks like a form loop or a bot. I haven't replied to any — want me to send the 3 that look real?" Stopping to ask the owner on abnormal volume applies in every mode of the speed-to-lead skill in Anthropic's Small Business plugin, whose gotchas file supplies this example.